**Q: Our managed settings file is readable only by root. Claude Code will refuse to start for normal users, right?**

Not on v2.1.285 or later. A read that the operating system denied, such as on a root-only file, doesn't trigger the `Unable to read managed policy settings.` exit. The session starts, but it runs without that source's policies.

That exit is for a deployed source that exists and fails to read for another reason, such as an I/O error, when no other admin source supplies a policy. A source that can't be parsed is a third case: Claude Code exits with a different message, which puts the source's name before `Managed settings document could not be parsed as a JSON object`. Before v2.1.285, a denied read did produce the `Unable to read` exit.